**Q: File naming convention for /claim-chart output?**

It depends on the chart type. The /claim-chart skill in the litigation-legal plugin of Anthropic's claude-for-legal repository uses four patterns, each ending in a date and each covering md, csv and xlsx files:

```
claim-chart-infringement-[patent#]-claim[#]-[target]-YYYY-MM-DD.{md,csv,xlsx}
claim-chart-invalidity-[patent#]-claim[#]-[ref]-YYYY-MM-DD.{md,csv,xlsx}
element-chart-[count-slug]-[side]-YYYY-MM-DD.{md,csv,xlsx}
chart-review-[subject]-YYYY-MM-DD.{md,csv,xlsx}
```

The first pattern is for patent infringement charts and names the patent, the claim number and the target. The second is for patent invalidity charts and names a reference in place of the target. Civil charts take the third pattern, built from the count and the side. Reviews of an existing chart take the fourth, which names the subject under review.